A workspace rate limit on the Claude API caps one workspace's usage, and anything that workspace leaves unused stays available to the organization's other workspaces. Suppose the organization's limit for a model is 2,000,000 input tokens per minute and one workspace is limited to 1,500,000.

| Limited workspace uses | Left for other workspaces |
| --- | --- |
| 1,500,000 (its limit) | 500,000 |
| 1,000,000 | 1,000,000 |
| 0 | 2,000,000 |

Per-workspace rate limit configuration is not available on Claude Platform on AWS.